`to_json()` and `to_dict()` are helper methods on response objects in the Anthropic Python SDK. Those objects are Pydantic models, and the message returned by `client.messages.create()` is one example. The first method produces a JSON string, and the second produces a Python dictionary.

```python
from anthropic import Anthropic

client = Anthropic()

message = client.messages.create(
    model="claude-opus-5-6",
    max_tokens=1024,
    messages=[{"role": "user", "content": "Hello"}],
)

json_str = message.to_json()
data = message.to_dict()
```